# Parallel Tool Use on the Claude API

A request to the Claude API can describe tools, which are functions that your own code runs when Claude asks for them. Claude asks by placing a `tool_use` block in its reply, and your code reports the outcome in a `tool_result` block. Parallel tool use means that one assistant turn carries several `tool_use` blocks instead of one.

This capability needs no opt-in. It is on by default and stays on unless you set `disable_parallel_tool_use`. A second default works together with it: `tool_choice` is `auto` when you don't change it. Under these two defaults, Claude may pick any tool specified in the request, and it may pick more than one of them in the same turn.

Permission to call tools in parallel is not a guarantee that Claude will do so. Current models usually issue the calls together when a request clearly needs more than one tool, which is what `claude-sonnet-5-5` did in the recorded run of a Claude Cookbook recipe published March 5, 2025. With other prompts or other models, Claude may request one tool, wait for its result, and only then request the next. Every call made this way adds a request/response round trip.

Because the number of calls in a turn can vary, a client should not assume a count. One rule covers both cases: find every `tool_use` block in the assistant turn, produce a matching `tool_result` for each, send all of those results in a single user message, and then continue the conversation. A turn with one call yields a user message with one result, and a turn with two calls yields a user message with two.